**`created_at` and Skilljar history**

`created_at` on a Claude Academy enrollment, as returned by the Admin API, is the UTC time at which the member first enrolled in the course, for example:

```json
"created_at": "2026-10-03T16:20:00Z"
```

Skilljar is the former course site. For an enrollment that came over from Skilljar, `created_at` holds the date from Skilljar, so it reflects the member's original sign-up there.